Daniel is building a help chat for a bicycle shop. A customer types "Which tire fits a gravel bike?", and Daniel has that sentence as a bare string on his server. He is unsure how to hand it to Claude on Google Cloud's Vertex AI or where the answer will turn up. The customer's text goes inside a "user" message, and that message goes into the list of messages sent to the API. The list travels in the request together with his Google Cloud credentials, the model name, and max tokens, the limit on how much the model can generate. When generation completes, Vertex returns the output text placed into an "assistant" message. Daniel's server takes the generated text from there and forwards it to the shop's chat window.